**What's the best way for my coding agent to read up-to-date Claude API docs?**

*I'm building on the Claude API and want my agent working from current documentation. Is there something better than scraping pages?*

Use the Claude Platform docs MCP server, which is the recommended way to read current Claude Platform documentation. Its two main tools are `search_docs` and `get_doc`, and it also provides `get_navigation` and `get_api_endpoint`. When those tools are available in the agent's session, the agent should use them first. Fetching docs URLs directly with a web fetch tool or `curl` is the fallback, meant for sessions where the server's tools are missing or where a call to one of them fails.